**Wouldn't it be simpler to add up all the ETH in a wallet and compare one number between TRES and DeBank?**

The tres-asset-balance-validation skill in the TRES Finance plugin for Claude Code warns against it: blindly aggregating native token balances across chains before comparing creates false discrepancies. Suppose the ETH on Ethereum matches perfectly while the ETH on Arbitrum has a gap. Summing the two masks the Ethereum match and produces a single misleading delta. Matching per chain preserves granularity and makes it easy to identify exactly which chain is out of sync. For that reason the skill matches by symbol and chain first, and aggregates only when DeBank returns fewer entries than TRES for the same symbol.